# Comparing the three channel members in `sources.model` and `sources.reply_mode`

In the Anthropic Terraform provider (public beta), the `anthropic_beta_claude_tag_slack_workspace` data source has a read-only `sources` attribute that reports which settings level each setting's value comes from. Under `sources.model` and `sources.reply_mode`, three members refer to a channel. They differ in which channel they identify and in whose identifiers they use.

| Member | Read-only contents | What is identified | Prefix |
|---|---|---|---|
| `slack_channel` | `slack_channel_id` (String) | the channel | `slch_` |
| `slack_parent_channel` | `slack_channel_id` (String) | the parent channel | `slch_` |
| `slack_grid_channel` | `slack.channel_id` (String) | the channel, by Slack's identifier | `C` or `G` |
| `slack_grid_channel` | `slack.workspace_id` (String) | the workspace the channel is in, by Slack's identifier | `T` |

The first two members are close twins. Each holds a single String called `slack_channel_id` whose value starts with `slch_`. The attribute name and the prefix match, so the enclosing member supplies the meaning: inside `slack_channel` the value is the channel's identifier, and inside `slack_parent_channel` it is the parent channel's identifier.

The `slack_grid_channel` member has a different shape. It holds a nested read-only attribute named `slack`, documented as "Slack's own identifiers for the channel under that other workspace." Two Strings sit inside it. One is `channel_id`, which starts with `C` or `G`, as in the example `C0456EFGH`. The other is `workspace_id`, which starts with `T`, as in the example `T0123ABCD`.

Every row of the table applies equally to `sources.model` and to `sources.reply_mode`.